A product manager wants the spoken words of her team's design reviews to reach the web app where the meetings are embedded, so she can work from the text afterward. Her developer asks what must be in place before writing the code.

The app uses Client View, the full-page option of the Zoom Meeting SDK for Web. In it, the `onReceiveTranscriptionMsg` event delivers transcription messages. The `zoom-meeting-sdk-web` skill, in the partner-built Zoom plugin of Anthropic's knowledge-work-plugins repository, attaches one condition: the event requires the "save closed captions" setting to be enabled. The developer should confirm that setting is on, then subscribe with `ZoomMtg.inMeetingServiceListener()`, the method Client View uses for its events:

```javascript
ZoomMtg.inMeetingServiceListener('onReceiveTranscriptionMsg', (data) => {
  console.log('Transcription:', data);
});
```